When an agent run goes wrong at a plant nursery's catalog tool, the log file shows nothing useful. The developer's Python loop looks for replies and for the agent finishing, and has no branch for failure.

Claude Managed Agents (beta, header `managed-agents-2026-04-01`) reports session errors as events of type `session.error`, delivered on the same stream as the agent's messages. The loop needs a case for that type. The handler below checks whether `event.error` is present before reading its `message`, falls back to `"unknown"` when it is missing, prints the result and stops reading:

```python
for event in stream:
    match event.type:
        case "session.status_idle":
            break
        case "session.error":
            error_message = event.error.message if event.error else "unknown"
            print(f"\n[Error: {error_message}]")
            break
```

Here `stream` is the object opened by `client.beta.sessions.events.stream(session.id)`. The conditional keeps the handler itself from failing on an absent `error` field.